**What should I set up before shipping on Claude Fable 5?**

*We're moving our API integration to `claude-fable-5`. How do we keep users from hitting a dead end when a safety check blocks a request?*

Configure a fallback from Claude Fable 5 (`claude-fable-5`) to Opus 4.8 (`claude-opus-4-8`), so that a blocked request is retried on the second model. Anthropic advises API customers to do this, and there are two ways to go about it:

1. **Server-side fallback.** This built-in feature is the recommended choice. It is available on the native Claude API and on Claude Platform on AWS, and is enabled with the beta header `server-side-fallback-2026-06-01`.
2. **Client-side fallback.** You build the fallback logic in your own application using the Anthropic SDK helpers.